`float` is the default value of `output_dtype`, the Voyage AI parameter that sets the data type of returned embeddings. Under this setting, each embedding arrives as a list of 32-bit (4-byte) single-precision floating-point numbers. Among the available data types, it offers the highest precision and retrieval accuracy. The following Python call with the `voyageai` package sets no `output_dtype`, so it returns floats:

```python
import voyageai

vo = voyageai.Client()
result = vo.embed(["Sample text 1"], model="voyage-4", input_type="document")
print(result.embeddings[0])
```